A bulk job can send a burst of 60 `POST` or `DELETE` requests to the beta Claude Tag API (Claude Enterprise organizations only), after which capacity returns at 1 request per second. `GET` requests draw on a different allowance: a burst of 120, refilled at 2 per second. All keys in the organization consume these same two budgets, which are kept apart from its other Admin API limits. A request made at either limit receives `429 Too Many Requests`.